# Reference: messages from `/fast` in Claude Code

The `/fast` command toggles fast mode, Claude Code's higher-priced, lower-latency configuration for supported models. Each refusal message names a requirement that isn't met.

**"Fast mode is not available on this provider"**
You are on Amazon Bedrock, Microsoft Foundry or Claude Platform on AWS. Fast mode is offered through the Anthropic Console API, on Claude subscription plans using usage credits, and on Google Cloud, which has conditions of its own.

**"Fast mode requires usage credits"**
Your Pro, Max, Ultra, Team or Enterprise account has usage credits turned off. Usage credits allow billing beyond the plan's included usage, and fast mode is charged to them directly even when plan usage is left.

**"Fast mode unavailable during evaluation. Please purchase credits."**
Your Claude Console organization is on the free Evaluation plan. Purchasing credits in Console billing settings clears the message. Console accounts don't use usage credits; the organization pays per token along with its other API usage.

**"Fast mode has been disabled by your organization."**
Three situations produce this text:

1. Fast mode was never enabled for the organization. Team and Enterprise organizations start with it disabled until an Owner explicitly enables it.
2. The organization deploys managed settings containing `fastMode: false`.
3. Managed settings contain `fastModePerSessionOptIn: true`, which refuses `/fast on` everywhere other than an interactive terminal session.

**"is not in your organization's allowed models"**
The model that `/fast` would switch to is excluded by the organization's `availableModels` allowlist. The refusal doesn't occur in a session that already runs on an allowed model with fast mode support, where `/fast` keeps the current model and enables fast mode on it.